Some Transcripts (readable message copies) in an Enterprise Frontier Safeguards (beta) Safety Case show a `sesn_...` value in `request.metadata.user_id`, where your own user ID would otherwise be. That value is a session ID. The same files have a `null` `response`, and their `request.messages` holds only placeholder text, which tools shouldn't parse because Anthropic can reword it. Transcripts of this shape come from Claude Managed Agents sessions, and they carry `claude-managed-agents` in `request.model`.